**Q: Which Claude for Financial Advisors connectors handle research, and which ones know about my clients and prospects?**

On the research side of Anthropic's Claude for Financial Advisors plugin, BlackRock brings Advisor Center's portfolio analytics, model portfolios and investment research resources. Capital Group, Franklin Templeton, Invesco, MSCI and Vanguard bring research, fund information or analytics; Capital Group's pieces, for example, come with author, publish date and source link. For client context, Wealthbox, Zocks, Jump and Nevis supply client records and meeting information. Prospecting runs through FINNY, which connects Claude to an advisor's campaign results and lets advisors enrich prospect lists from their CRM or upload new lists.